Confirm the domain before retiring a tunnel, because the action is permanent and the replacement tunnel has a different domain. In Claude Enterprise, once the old install of an MCP tunnel showing "This is a beta tunnel" has been stopped, the Owner opens the entry with the old domain in claude.ai. There are no connect or setup tokens on it to revoke first, so the Owner goes straight to the three-dot menu and chooses **Archive**.